`ant` CLI commands go to Claude Platform on AWS once `AWS_REGION` and `ANTHROPIC_AWS_WORKSPACE_ID` are both set, and no client object has to be built. One command is excluded from this routing: `ant beta:worker`. The CLI raises no error if the workspace ID is absent, so check the configuration explicitly:

```bash
ant auth status
```